Teams in a city-wide puzzle hunt text their guesses to a hint agent, and the Go service behind it watches several strands of the agent's work at once. The developer looks for a way to post a guess into the strand that he is watching and finds no such method.

In Claude Managed Agents (beta), input goes to the session. Those strands are session threads, and their events are for reading only:

```
Send:  client.Beta.Sessions.Events.Send
Read:  client.Beta.Sessions.Threads.Events.List
       client.Beta.Sessions.Threads.Events.StreamEvents
```

The Python and TypeScript equivalents are `client.beta.sessions.events.send` for sending, and `list` and `stream` under `sessions.threads.events`. The service therefore sends each guess with the session-level method and keeps its thread streams for display. It also cannot open a thread per team through the SDK: session threads have no `create`, `update` or `delete` method, only `list`, `retrieve` and `archive`.